`tool_choice` type `auto` replaces forced tool use on Claude Opus 5.6, where the types `any` and `tool` return a 400 error. Pair `auto` with strict tool use or structured outputs, and say in the prompt when the tool applies. Under `auto`, Claude Opus 5.6 might not call the tool, so the application has to handle a response that contains no `tool_use` block.